**I remember the Android app launching with an older, smaller Claude model. Is that right?**

No. When Anthropic launched the Claude Android app on July 16, 2024, it gave Android users access to Claude 3.5 Sonnet. At that time Anthropic described Claude 3.5 Sonnet as "our most powerful model," so Android users got the company's top model as of the launch date. That description reflects Anthropic's lineup on July 16, 2024, and is a statement about that moment, not about later models.